**How do I describe a tool to Claude in Java without hand-writing JSON Schema?**

*I'm new to tool use and would much prefer to write a normal class.*

The Anthropic Java SDK can derive a tool (a function Claude can ask your code to call) from a plain Java class. Two Jackson annotations supply the descriptions. `@JsonClassDescription` goes on the class and explains the tool, while `@JsonPropertyDescription` goes on each public field and explains that parameter. Import both from `com.fasterxml.jackson.annotation`.

```java
import com.fasterxml.jackson.annotation.JsonClassDescription;
import com.fasterxml.jackson.annotation.JsonPropertyDescription;

@JsonClassDescription("Get the weather in a given location")
static class GetWeather {
    @JsonPropertyDescription("The city and state, e.g. San Francisco, CA")
    public String location;
}
```

Make the class top-level or a `static` nested class, since Jackson Databind cannot instantiate non-static inner classes. Register it with `addTool(GetWeather.class)` on the beta `MessageCreateParams` builder.